**Availability of the new version of Claude projects on Pro, Max, and Ultra**

The new version of Claude projects, in which a project is one conversation that Claude splits into parallel cloud threads, is a beta that is rolling out in stages. On Pro, Max, and Ultra plans it is arriving in chat, Cowork, and Claude Code. Users who don't have access yet can join the waitlist.